For an organization-wide introduction to Claude Cowork, the goal is that each person leaves having delegated a real task to Claude and received a deliverable, something more than a chat reply. Trainers explain the interface and file access (choosing which folders Claude Cowork can read from and write to) as attendees need them for the task, with no separate feature lesson. Workshops built this way last between 30 and 60 minutes and are called All-Staff 101 sessions.